`research-desk/prompts/memo_task.md`, a file in Anthropic's GitHub repository anthropics/cwc-workshops, is the task prompt for the Research Desk's scheduled weekly memo. The Research Desk is workshop sample code for Claude Managed Agents that builds an equity research desk reading SEC filings. The file is a template with two placeholders, `{watchlist}` and `{edgar_identity}`. Its opening line shows the first one:

```
You are running the desk's scheduled weekly memo. Watchlist: {watchlist}.
```